**Synchronization patterns in the Collaborative Apps guide**

The Collaborative Apps guide, part of the Zoom plugin in Anthropic's knowledge-work-plugins repository, lists three patterns for synchronizing shared state among participants in a Zoom App and rates the complexity of each. SDK messaging is rated low. Server relay is rated medium. CRDT sync, which the guide labels conflict-free, is rated high. The technologies behind them are, in the same order, `connect()` with `postMessage()`, Socket.io or WebSocket, and Y.js with WebRTC.